**Clearing out a never-used bucket record, by click or by code**

A Cloud Storage bucket that you registered for Enterprise Frontier Safeguards (beta) but never used in a workspace can have its record removed. In the Claude Console, find it under **Storage destinations**, confirm that it shows **Needs setup** or **Ready**, and choose **Delete** from its row menu. Through the Admin API, the record is an External Storage with status `pending_configuration` or `available`, and Anthropic deletes it immediately and returns its `id`. The Python method is `external_storage.delete`:

```python
import anthropic

client = anthropic.Anthropic()
result = client.beta.organization.external_storage.delete(
    "estrg_01SDCCSbTxrXDpWc1phhtcfK"
)
print(result.id)
```